A radio station's playlist-notes backend contains two bits of low-level code. One encodes a payload itself before sending it through the Claude client, and the other checks an object's type to decide whether a reply is arriving piece by piece. Both patterns are reviewed when the `anthropic` Python SDK moves from 0.x to 1.x.

The first is raw bytes passed as `body=` on `client.get`, `post`, `put`, `patch` or `delete`. The value may be a `b"..."` literal, the result of `.encode()`, or a variable that holds `bytes`. The second is an `isinstance(` check against `Stream` or `AsyncStream` that is aimed at message streams.

```bash
rg -n -F "body=" src/
rg -n -F "isinstance(" src/
```

Both searches are broad. Only `body=` values that are `bytes` on those client calls, and only checks against those two classes, belong on the checklist.